# How to trace changes to an organization's name, icon and addresses

After a rebrand or an office move, the Claude Compliance API activity feed shows which organization details were edited. Four activity types are involved.

**1. Request them together.**

```
GET /v1/compliance/activities?activity_types[]=claude_organization_settings_updated&activity_types[]=organization_icon_updated&activity_types[]=organization_icon_deleted&activity_types[]=organization_address_updated
```

Keep paging until `has_more` is `false`, because a page can hold fewer than `limit` activities while more remain.

**2. Find the rename.** A change to the organization name appears inside a `claude_organization_settings_updated` activity, as an entry of type `name` in the `updates` array. That array can hold any of 190 entry kinds, so skip the unrelated ones.

```json
{
  "type": "name",
  "previous_value": "Harbor Labs",
  "current_value": "Harbor Systems"
}
```

Here `previous_value` is the name immediately before the change and `current_value` the name immediately after; each is a string or null. Other entries use other value types: a `capabilities` entry, for organization capabilities, holds arrays of strings or null.

**3. Check the icon.** `organization_icon_updated` is recorded both for an upload of the custom icon and for a replacement. Removal of the icon is recorded as `organization_icon_deleted`.

**4. Check billing and shipping details.** An `organization_address_updated` activity records an update to the billing or shipping address. Four optional flags, each boolean or null, show which parts were touched:

```json
{
  "type": "organization_address_updated",
  "billing_address_updated": false,
  "billing_name_updated": true,
  "shipping_address_updated": true,
  "shipping_name_updated": false
}
```

In this activity the billing name and the shipping address changed, while the billing address and shipping name did not. The billing and shipping names are reported through these flags, apart from the organization `name` setting in step 2.